Organization instructions in Claude Enterprise reach members inside the conversation, at the moment cost is incurred, instead of sitting in a document that members would have to find. Several instructions can help with consumption: keep answers to the short version unless the member asks for more, work from the files the task needs rather than everything attached, and reserve the highest effort for work that needs it. They act as soft steering that can shape Claude's output and are not a hard limit.